**Claude Tag access: channels compared with one-to-one DMs**

Claude Tag, which is Claude working in Slack, ties access to the place where a conversation happens. In a channel, access belongs to the channel: Claude uses the connections (linked tools such as GitHub or Drive) that an admin set for it, builds up channel memory, and bills the organization. In a one-to-one DM, access belongs to the person. Claude works through that person's own claude.ai connectors, stays outside channel and workspace memory, shows the work to that person alone, and charges their seat.